**Asking Claude to send the file**

Wei has signed URLs working in his video-review company's storage, and his MCP server has approved a client's PDF storyboard. He tried returning the URL as text in the tool result, and nothing was uploaded.

The experimental MCP extension `io.modelcontextprotocol/files` expects an upload request as the response to Claude's first `tools/call`. It is a result whose `resultType` is `input_required`, with a `requestState` and upload targets in `_meta`:

```json
{
  "result": {
    "resultType": "input_required",
    "requestState": "...",
    "_meta": {
      "io.modelcontextprotocol/files": {
        "uploads": [
          {
            "fileId": "file-1",
            "url": "https://upload.example.com/u/01JD3V7K2M?sig=...",
            "headers": { "Content-Type": "application/pdf" },
            "credentials": "omit"
          }
        ]
      }
    }
  }
}
```

A target says where one file goes, and `fileId` is that file's `id`. Wei lists one target for each file with a `size` above 0 and no `data`, the field for inline bytes. His library must support MCP revision 2026-07-28 and let a tool return `input_required` with custom `_meta`; version 1.32.2 of `@modelcontextprotocol/sdk` supports no uploads. The connector must be added from the Connectors Directory.